**We run Claude Code from scripts with `-p`. There's no startup screen, so how would we notice that a model is retiring or got swapped for a newer one?**

It depends on the output format. From Claude Code v2.1.182, non-interactive mode (the `-p` flag) writes the warning to stderr when you use the default text output format. That warning appears when your Claude Code version lists a retirement date for the requested model ID on your provider, or remaps the model to a newer one, so capture stderr in your script.

With `--output-format json` or `--output-format stream-json`, look in the structured output instead. Read the `modelUsage` field of the result message, which gives the actual model, and compare it with the model you requested.